**Q: We have a bunch of workspaces in the Claude Console, a few still on Legacy ZDR. Do I need to coordinate one big cutover to Enterprise Frontier Safeguards?**

No big cutover is required. On Claude Platform, Enterprise Frontier Safeguards (EFS, in beta) is turned on one workspace at a time. When you enable it in one workspace, the others don't change, and that includes any on Legacy ZDR (Zero Data Retention).

The procedure differs on two platforms. With Legacy ZDR on Claude Platform on AWS or on Claude Models on Google Cloud (Anthropic managed), you create a new workspace and select **Enterprise Frontier Safeguards** as you create it.